One shared paging helper will not cover every Claude API list endpoint, since two cursor schemes are in use. Many endpoints accept `page` and return `next_page`. The Models API, the Message Batches API, and several Admin API endpoints follow the other scheme: requests carry `after_id` or `before_id` as query parameters, and responses contain `has_more`, `first_id`, and `last_id`. Check an endpoint's reference page to see which fields it uses.